**I see both `Client` and `ClientBuilder` in Rust examples for Claude, and both have `from_env()`. Which one am I supposed to use?**

Either one gets you a client in the Anthropic Rust SDK (in beta); the choice depends on whether you want to configure anything in code. `Client::from_env()?` hands back a ready client in one step:

```rust
let client = Client::from_env()?;
```

`ClientBuilder::from_env()` gives you a builder instead. You chain the settings you want and finish with `.build()?`, for example to supply the API key from your program:

```rust
let client = ClientBuilder::from_env()
    .api_key("my-anthropic-api-key")
    .build()?;
```

The builder is also where `.base_url()` and `.credentials()` go, when requests are routed to a gateway that expects your own access tokens.